An investigator who looks into suspicious account activity spends long hours gathering a customer's information and then writing up the findings. He asked whether an AI model could shorten that work while leaving him on the case. N26, the fully licensed digital bank, uses Claude in this way in its financial crime analysis, according to Anthropic's customer story. Claude assists the analysts in three ways. It synthesizes customer data, it recommends actions, and it auto-drafts investigation reports. The role described is assistance to analysts: the actions come as recommendations and the reports come as drafts. This deployment is one of more than 15 internal applications into which N26 has integrated Claude since it began working with it in 2024.